Rafael is building two things for a sales organization: a live wallboard that should react to Zoom activity as quickly as possible, and a summary report that managers read the next morning. He has to decide how each one receives events from Zoom.

The Zoom plugin for Claude covers this in the decision tree of its `general` skill's preflight runbook. An integration that needs the lowest-latency events should use websockets; otherwise webhooks are acceptable. These are the two event models the runbook names, and defining the event model, along with correlation IDs, is the third step of its lifecycle order.

Applying the rule, Rafael picks `websockets` for the wallboard, where delay matters most. The morning report has no such need, so `webhooks` are acceptable there.